**`www.example.com` and `example.com` are separate entries**

`www.example.com` is an ordinary subdomain as far as the `allowed_domains` and `blocked_domains` lists of Claude Managed Agents (beta header `managed-agents-2026-04-01`) are concerned. Listing it for `web_search` or `web_fetch` does not cover `example.com`. The bare name covers both, since an entry includes its subdomains. The no-duplicates rule sees two different domains here, so this Python SDK entry contains no duplicate, although its second item alone would suffice:

```python
{"name": "web_fetch", "allowed_domains": ["www.example.com", "example.com"]}
```